A trade association publishes a calendar of its online gatherings. The webmaster wants the site to pull the schedule from Zoom Events automatically, and the programme director wants a back-office page for adding, editing and removing gatherings.

Both needs are met by the basic event scopes in the classic OAuth scopes reference of the partner-built Zoom plugin (anthropics/knowledge-work-plugins). Scopes are the permissions that an app requests.

For the calendar, `zoom_events_basic:read` ("View your Zoom events") and `zoom_events_basic:read:admin` ("View all events information") cover List events and Get an event.

For the back office, `zoom_events_basic:write` ("Manage your Zoom events") and `zoom_events_basic:write:admin` ("View and manage events information") cover Create an event, Update an event, Delete an event and Event actions.

The webmaster picks from the read pair, and the director's page draws on the write pair.